**`ANTHROPIC_VERTEX_BASE_URL` with `CLAUDE_CODE_SKIP_VERTEX_AUTH`**

`ANTHROPIC_VERTEX_BASE_URL` and `CLAUDE_CODE_SKIP_VERTEX_AUTH=1` are a gateway endpoint and its auth-bypass flag. Claude Code forwards such a pair, with `ANTHROPIC_CUSTOM_HEADERS`, to a background session (agent view, research preview) when the dispatching shell selects the provider:

```bash
export CLAUDE_CODE_USE_VERTEX=1
export ANTHROPIC_VERTEX_BASE_URL="<your gateway endpoint>"
export CLAUDE_CODE_SKIP_VERTEX_AUTH=1
```

The conditions for a shell-exported `ANTHROPIC_BASE_URL` apply. The supervisor, which restarts session processes, must have started from a shell exporting the same gateway. You must also background your own session with `←` or `/background`, or dispatch, wake, or `claude respawn` a session in your current directory. The pair affects only the running process and is never written to disk.